**Turning retrieved MongoDB documents into readable text for Claude**

Retrieved articles reach Claude as plain labeled text in the Claude Cookbook's Python RAG tutorial for MongoDB (March 2024). Starting from an empty string, the code appends one newline-terminated entry per search result, covering `title`, `companyName`, `companyUrl`, `published_at`, `url` and `description`. Every field is read with `'N/A'` as its default value, as in the first and last lines of an entry:

```python
f"Title: {result.get('title', 'N/A')}, "
f"Description: {result.get('description', 'N/A')}, \n"
```

The function that does this formatting is `handle_user_query(query, collection)`.